**Twenty workers, a fresh session every five calls**

To see how an HTTP or SSE MCP server copes when 20 workers keep replacing their sessions for half a minute, five calls per session, use the MCP Inspector CLI like this:

```bash
mcp-inspector --cli https://example.com/mcp --method tools/call --tool-name search \
  --tool-arg query=mcp --load --load-concurrency 20 --load-duration 30 \
  --load-churn --load-churn-calls 5
```

Each worker connects, calls `search` with `query=mcp` five times, disconnects and starts over until the 30 seconds end. The cycling is switched on by `--load-churn`, and the five comes from `--load-churn-calls`.